**Q: A colleague told me that Qlane has separate tools for drafting test cases and for creating them. Is she right? And what about test plans?**

She is right. The Qlane connector in the Claude marketplace lists both `draft_test_cases` and `create_test_cases`, and it also lists `get_test_case_drafts`. The remaining test case tools are `get_test_case`, `list_test_cases` and `archive_test_case`.

For test plans there are two tools: `create_test_plan` and `get_test_plan`. Qlane's listing says that a user can turn a diff into a test plan, and that a QA baseline explores the app and writes its test cases. Qlane runs the app and does its testing in a real browser.